When the administrator who connected a third-party app to a Claude Console organization leaves, the connection keeps working, because it belongs to the organization. Other members don't need to approve it separately either, since one approval applies to the entire organization, and an organization can't have more than one link to the same app. These rules describe linked billing, the beta feature under which Anthropic bills the organization for Claude usage in the app.